A bookkeeper is listing software costs for a physiotherapy practice that uses GoHighLevel. The practice wants to add a scheduling plugin to Claude and may add related plugins from the same maker later. She asks whether each one needs its own plan.

The listing for Appointment Booking for GoHighLevel, a MakeBox plugin in the Claude marketplace, answers this directly: "One MakeBox plan covers all the tools and all MakeBox plugins for GoHighLevel."

By the listing's account, then, the plan is not tied to the appointment features alone. It covers the full set of MakeBox tools for GoHighLevel, which the listing counts at more than 700 actions, and it covers the other MakeBox plugins for GoHighLevel as well. Going by that statement, she enters one MakeBox plan on her list.